# Briefing: Letting the Compiler Catch Drift in anthropic-sdk-typescript

Several rules in the CLAUDE.md of the Anthropic SDK for TypeScript turn a silent mismatch into a type-checking failure.

**Tripwires.** Listing generated fields by hand, where a missed member would cause a bug, is a common mistake unless a tripwire guards the list. A tripwire stops compiling when the spec changes the generated type and the hand-written list does not follow. Enforcement comes from `tsc` by way of `./scripts/lint`; the test runner plays no part.

**The `@internal` tag.** Any statement with `@internal` in its doc comment is dropped from the published types by the build, even an `import` beneath a file-header comment. Contributors are told to tag only declarations that no published type refers to. Because `./scripts/lint` type-checks both the built declarations and the generated tests against them, a harmful tag fails there.

**Suppressions.** When the checker itself is wrong, the rule is `@ts-expect-error` with a reason. Unlike `@ts-ignore`, that suppression fails once it is no longer needed.

**Single definitions.** Types are derived from one constant so that list and type can't drift apart:

```ts
(typeof X)[number]
```

A state with several cases is modeled as one discriminated union and not as parallel maps, and unions are narrowed by their discriminator, not by a structural cast.

**Related style rules.** Functions return `unknown` in place of `any`, and `as never` and `as unknown as` casts are avoided unless absolutely necessary. Private members are written `#name`, without the TypeScript `private` keyword. Options that stay in JavaScript are camelCase, and anything sent to the API as-is retains its snake_case wire name.